**Q: Do I have to write my own classifier for Claude Approvals, or does anything ship ready to use?**

Two classifiers come prebuilt from Anthropic: `claude/code_review` and `claude/diff`. A classifier answers a question about a pull request's change, and these two need no definition from you. To use one, write its name in a condition in one of the rules in your policy file, `.claude/approvals.yml`:

```yaml
if: "claude/code_review = pass"
```

`claude/code_review` reports whether Code Review passed. `claude/diff` reports how much a pull request changed since an approval or an earlier answer, and you read it in a condition under `reuse`, which says what continues to count after a push. Claude Approvals is in public beta for organizations on Team and Enterprise plans.